Storing a million prompt tokens costs $2 more than the base input rate with the 5-minute cache and $8 more with the 1-hour cache: $10 and $16 against a base of $8 per million tokens. Once cached, those million tokens are read back for $0.20. This pattern of a costlier write and a much cheaper read is the prompt caching price structure of Claude Fable 5.2.